**Decision guide: when floor-view setup pauses in Claude for Manufacturing**

The daily-production-report skill of the Claude for Manufacturing plugin matches labels on a floor plan to assets in the plant's data. Its instructions name several points where Claude asks instead of proceeding.

*Is the file a DWG or other CAD format?* It cannot be read directly. Claude says so and requests a PDF or image export.

*Does the plan show more than one floor, or a mezzanine?* Claude points this out, asks for floors one at a time, and begins with the main floor, as other floors are not supported yet.

*Is a label hard to read?* Every label is marked `clear` or `unsure`, the latter when it is small, rotated, overlapped, cut off or low-contrast. An `unsure` label never yields a proposed asset. Claude quotes its reading with a question mark for the user to correct.

*How much of the drawing is hard to read?* The `read_confidence` value decides:

- `clean`: every label is `clear`.
- `partial`: some labels are `unsure`, and Claude lists them.
- `poor`: over a quarter of the machines are `unsure`, or the text cannot be read at normal size. Claude stops, guesses no labels, and asks for a clearer plan or larger export. The quarter is a starting cutoff that the plant has not set.

*Could one label fit two assets?* Claude proposes none and asks which.

*How far does a yes reach?* It is given per match or per zone, and a general "looks good" confirms only displayed rows. Above about 12 machines, each zone is shown, approved and saved in turn. Zones left unanswered keep the status `proposed` and draw no figures.

*Has the user given a name or role for the confirmation?* If not, nothing is saved and the rows stay `proposed` until one is given. The account is never used to fill it in.